Baselines for judging a two-model Claude pairing should come from your own workload. There are two: the same model at lower effort, and the next model down running alone. For an advisor pairing, where a smaller executor model consults a stronger model on demand, the comparison also has a limited shelf life. Model releases move both the capability gap and the price ratio between the two models, so recheck the pairing at every release.